To adjust how it works for different users without changing what it can do, the regulatory-legal plugin sorts its day-to-day user into one of three roles. Attorneys, paralegals and legal ops staff under attorney oversight count as lawyers or legal professionals. Founders, business leads, contracts managers, HR and procurement staff who can consult an in-house or outside attorney count as non-lawyers with attorney access. People handling matters themselves are non-lawyers without regular attorney access. The question appears in Part 0 of the cold-start-interview skill in anthropics/claude-for-legal.